Trimming reference material to save context is unnecessary when unused files carry no context penalty. A team on Claude Platform can store comprehensive API documentation, extensive examples, large datasets and dozens of other reference files in one directory. For a task that involves only the sales schema, Claude loads that schema and leaves the other files unread on the filesystem at zero tokens. This is why Agent Skills are described as having no practical limit on bundled content.